`/workspaces/{workspaceId}/reservations` is the Zoom Rooms API path for a workspace's reservations. As listed in `rooms.md` in the partner-built Zoom plugin (anthropics/knowledge-work-plugins), GET lists reservations (`listReservations`) and POST creates one (`createReservation`). Adding a reservation ID allows reading, updating and deleting, and a `/questionnaires` suffix lists that reservation's questionnaires.

```
GET    /workspaces/{workspaceId}/reservations
POST   /workspaces/{workspaceId}/reservations
GET    /workspaces/{workspaceId}/reservations/{reservationId}
PATCH  /workspaces/{workspaceId}/reservations/{reservationId}
DELETE /workspaces/{workspaceId}/reservations/{reservationId}
GET    /workspaces/{workspaceId}/reservations/{reservationId}/questionnaires
```